A paralegal at a retail chain opens the instructions for starting work on a new country and finds them surprisingly short. She had expected a detailed method for choosing how to employ people abroad, plus templates, and asks where they are kept.

In the employment-legal plugin of Anthropic's claude-for-legal repository, the `expansion-kickoff` skill holds only a few steps and examples. The substance lives in a separate reference skill named `international-expansion`. That skill contains the detailed EOR (employer of record) vs. entity framework, the cross-functional questions, the briefing templates and the tracker schema. The `expansion-kickoff` skill says to load `international-expansion` before doing substantive work, and its second instruction tells Claude to load it and run the full workflow. To review the framework or templates, she should read `international-expansion`.